Most-favored-nation (MFN) terms show up twice in the M&A diligence schema of Anthropic's claude-for-legal tabular-review skill. Pricing protection has its own column, labeled "MFN / Pricing Protection":

```yaml
    - id: most_favored_nation
      label: "MFN / Pricing Protection"
      type: classify
      options: [none, mfn_pricing, price_matching, benchmarking_right]
```

Restrictions on competing or dealing with others are classified as `none`, `exclusive_supplier`, `exclusive_customer`, `non_compete`, `non_solicit`, `territory_restriction` or `most_favored_nation`, so the same word is also an option value there. That list belongs to the column labeled "Exclusivity / Non-Compete", with the id `exclusivity`.